**The `<athlete_information>` tag in a prompt template**

`<athlete_information>` is a descriptive, custom XML tag that groups the interpolated inputs of a meal plan prompt template for Claude. Each line inside it contains a placeholder in braces that is filled with a value from `prompt_inputs`:

```
<athlete_information>
- Height: {prompt_inputs["height"]}
- Weight: {prompt_inputs["weight"]}
- Goal: {prompt_inputs["goal"]}
- Dietary restrictions: {prompt_inputs["restrictions"]}
</athlete_information>
```

Enclosing the four lines makes it explicit that their values are external input about the athlete. They are thereby marked as separate from the instructions that the rest of the prompt gives to Claude.